**Q: My understanding is that when I accept or reject code in Claude Code, Anthropic collects that as feedback. Have I got that right, and what else is included?**

You have it right. Anthropic states in the README of anthropics/claude-code that it collects feedback when you use Claude Code, and that this feedback includes three things:

- usage data, with code acceptance or rejections given as the example;
- associated conversation data;
- user feedback submitted via the `/bug` command, which reports issues from within Claude Code.

For how the data is used, the README refers readers to Anthropic's data usage policies. It also points to the Commercial Terms of Service and the Privacy Policy for full details.